# Questions and Answers on Taking Inventory of Plugins and Roles with the Claude API

The Claude API's beta organization endpoints include `GET` calls that describe an organization's Plugins and RBAC Roles.

**Where do the organization's Plugins live?**
They live in plugin marketplaces. `GET /v1/organizations/plugin_marketplaces` returns the organization's own marketplaces along with members' personal ones, newest first.

**How can I see what a Plugin has stored?**
Call `GET /v1/organizations/plugins/{plugin_id}/versions` for its versions, which come newest first. For a single version, `GET /v1/organizations/plugins/{plugin_id}/versions/{version}` retrieves one by ID or gives the Plugin's newest.

**Can I get the files themselves?**
Yes. Download Plugin Version Archive, `GET /v1/organizations/plugins/{plugin_id}/versions/{version}/content`, delivers that version's `.zip` archive exactly as stored. Downloading a Plugin from a member's personal plugin marketplace can be recorded on the Compliance API activity feed.

**With whom has a member shared a Plugin?**
For a member-owned Plugin, `GET /v1/organizations/plugins/{plugin_id}/shares` lists the shares that its owner has given, starting with the most recently granted. The recipient of a share is every member of the organization, an RBAC Group (a group of Users in the Claude Enterprise tenant), or one member.

**Which roles exist, and what does each one grant?**
`GET /v1/organizations/rbac_roles` lists the organization's RBAC Roles, and `GET /v1/organizations/rbac_roles/{rbac_role_id}` retrieves one by ID. Adding `/permissions` gives `GET /v1/organizations/rbac_roles/{rbac_role_id}/permissions`, which lists the permissions granted by that role.